The Usage and Cost Analytics API, Anthropic's beta API for token usage and cost, refreshes its data after a delay. According to Anthropic, the data typically refreshes within 4 hours, but a refresh can take up to 24 hours. The API reports these figures for Claude Console and Claude Enterprise organizations.